**Letting agent tools reach additional hosts on Vercel**

When a tool running in a managed-agent session needs a host beyond the defaults, the Vercel self-hosted sandbox quickstart in anthropics/claude-quickstarts requires that host to be added to the sandbox's network policy. As shipped, the policy permits outbound traffic to `registry.npmjs.org` and to the Anthropic API host. Extra hosts go into the call that the webhook function uses to start each Vercel Sandbox, which is `Sandbox.create()`.